Organizations can now change more than the way they write code: they can rework the software development lifecycle from end to end. Two developments make this possible, namely more advanced models and more advanced harnesses. This argument is the conclusion of the AI-native SDLC playbook, a Claude Academy course, where SDLC stands for software development lifecycle.